"What's the weather in Paris? Also check London." is the kind of phrasing to replace when both lookups should arrive as tool calls in the same response. A better version is "Check the weather in Paris and London simultaneously." The most direct option is "Please use parallel tool calls to get the weather for Paris, London, and Tokyo at the same time." Rewording a single request like this is user message prompting for parallel tool use in the Claude API. Like other targeted prompting, it makes parallel calls more likely on all Claude models.